At a game studio, three teams each have their own workspace on the Claude Platform. The head of the tools team wants to try encrypting his team's stored data with a key that the studio owns, but the narrative and support teams ask whether his trial will change anything for them.

It won't, as long as their workspaces have no key attached. Customer-managed encryption keys (CMEK), which encrypt certain data at rest with a key held in the organization's AWS KMS or Google Cloud KMS, are attached per workspace. Anthropic states that workspaces without a key aren't affected. Once the studio has access through its Anthropic account team, an admin can attach a key to the tools workspace alone, using the Claude Console or the Admin API, and leave the other two workspaces as they are.